**If I add my own rules with `/permissions`, do they replace Claude Code's defaults? And is that list the only protection?**

Your rules don't replace anything. Claude Code pre-approves a small set of safe commands out of the box, and everything you add through `/permissions`, the command for pre-allowing common safe commands, is additive to that baseline. The built-in approvals stay in place, with yours on top.

The allowlist is also only part of the picture. Claude Code's permission system is built in layers: prompt-injection detection, static analysis, sandboxing and human oversight. Note that sandboxing is off by default and may be disabled by your organization's policy.